A web research agent on `claude-opus-5-5` fetched a page containing planted instructions. Its developer cut that text out of the stored history, and the next Claude API request returned a 400 error saying a thinking block "is bound to a different conversation."

The edit tripped the prefix check in preserved thinking, which fails a thinking block when content before it changed after Claude produced it. The usual quick remedy is setting `thinking.block_binding.prefix_mismatch_behavior` to `"drop_block"` with the beta header `anthropic-beta: thinking-binding-controls-2026-08-01`. This case is an exception to that remedy.

When the change was removing a secret, personal data, or injected text, the developer removes the thinking by hand instead of sending `"drop_block"`. The same holds when requests turn thinking off. Taking out only the one block named in the error isn't enough.